**Annotated script: measuring the discount on Claude spend**

Each row from the cost endpoint of Claude Platform's Usage and Cost Analytics API (beta) carries two prices, and their difference is the discount. This Python script prints it for every model, cost type, and token type in September 2026.

```python
from decimal import Decimal
import anthropic

client = anthropic.Anthropic()

rows = client.beta.organization.analytics.cost.list(
    starting_at="2026-09-01T00:00:00Z",
    ending_at="2026-10-01T00:00:00Z",
    group_by=["model", "cost_type", "token_type"],   # (a)
    order_by="list_amount",                          # (b)
)

for row in rows:
    listed = Decimal(row.cost.list_amount) / 100     # (c)
    discounted = Decimal(row.cost.amount) / 100      # (d)
    print(row.group.model, row.group.cost_type,
          row.group.token_type, listed - discounted)
```

**(a)** `cost_type` separates `tokens`, `web_search`, `code_execution`, and `session_usage`. `token_type` then breaks up the `tokens` portion alone. A model ends up with five token rows and three others, eight in all.

**(b)** This ranks by list-price cost. Leaving the argument out ranks by `amount`, and `time` is the only other accepted value.

**(c)** The fields arrive as decimal strings, not JSON numbers, and their unit is cents with six decimal places. Dividing by 100 gives dollars. No currency conversion is needed, because `currency` is always `"USD"`.

**(d)** `amount` reflects discounts but precedes credits, so the printed difference contains no credits.

Take a row for model `"claude-opus-5"`, cost type `"tokens"`, and token type `"cache_read_input_tokens"`. With `list_amount` at `"51600.000000"` ($516.00) and `amount` at `"41280.000000"` ($412.80), the script prints a difference of 103.20 dollars, which is 20 percent of the list price.